**`BetaToolResultBlockParamContentUnion` and `OfText`**

`anthropic.BetaToolResultBlockParamContentUnion` is the value that a tool handler returns when used with the Anthropic Go SDK's beta tool runner. A handler is the Go function that executes a tool Claude has called. For a text result, set the `OfText` field to a pointer to an `anthropic.BetaTextBlockParam`, put the string in `Text`, and return `nil` as the error.

```go
return anthropic.BetaToolResultBlockParamContentUnion{
    OfText: &anthropic.BetaTextBlockParam{
        Text: "The weather in Paris is sunny, 72°F",
    },
}, nil
```